A prompt that fit the context window according to a count taken on Claude Opus 4.5 has not been checked for Claude Mythos 5.2. Carrying token counts over from any model before Claude Opus 4.7 is a migration pitfall for Claude Fable 5, 5.1 and 5.2 and Claude Mythos 5, 5.1 and 5.2, because their tokenizer counts the same text roughly 30 percent higher, varying with content. Cost estimates built on the old numbers have the same flaw. The remedy is to run each prompt through `messages/count_tokens` again with the target `model` ID, for example `"claude-fable-5-2"`.